**We'd rather not reject big uploads in Inference hooks. Is "Allow with no check" harmless?**

It opens a bypass. In the file checks beta of Inference hooks for Claude Enterprise, **Files over the limit** decides the fate of a covered file that exceeds your **Largest file size (MB)** value.

**Block** is the default. It refuses the oversized file, unless you're in shadow mode (where a deny blocks nothing) or the file falls outside the rollout percentage.

**Allow with no check** passes the file without sending a file frame, so your AI security server gives no file verdict on it. A member can then skip the check just by making a file bigger than the limit. The setting saves right away when you choose.